# How to let a research agent cross-check many sources in the background

Suppose a Claude Managed Agents (beta) agent must compare claims across a large set of reports. Work with this many pieces, like any agent that uses other agents, calls for dynamic workflows: the agent writes a program that runs many agents in phases and combines their output, and the server carries it out as a background workflow run. The agent may keep working or finish its turn meanwhile.

**Step 1: enable workflows and say when to use them (Python SDK).**

```python
researcher = client.beta.agents.create(
    name="Source checker",
    model="claude-opus-5-6",
    system="You cross-check claims against reports. When there are many reports, start a workflow run that reads them in parallel.",
    multiagent={"type": "multiagent_20261001", "workflows": {"type": "enabled"}},
)
```

This is an agent setting in Managed Agents and should not be confused with the `Workflow` tool in Claude Code. For an existing agent that is leaving the older `coordinator` type, send the `system` line about starting a run in the same `agents.update()` that changes the type and enables workflows. The type is not available on Amazon Bedrock.

**Step 2: cap the spend.** Every agent in a run uses tokens, so the session gets a budget. The amount is in cents, so `"2500"` is $25.

```python
session = client.beta.sessions.create(
    agent=researcher.id, environment_id=env.id, async_tools={"type": "enabled"},
    budget={"type": "limit", "max_list_cost": {"amount": "2500", "currency": "USD"}},
)
```

**Step 3: know how to switch it off.** Deleting the `workflows` member does not disable the feature, because it defaults to enabled on `multiagent_20261001`. To hold costs down, or when workflows are unwanted, write `"workflows": {"type": "disabled"}`.